**Questions and answers: restaurants and the Yelp plugin for Claude**

*Is the Yelp plugin meant for restaurant searches?*
Yes. Its listing in the Claude marketplace describes it as suited to everyday local needs, and discovering a restaurant and making plans is one of the examples given, alongside finding a contractor or an auto repair shop.

*Can a table be booked?*
For supported restaurants, a user can check reservation availability and book a table on Yelp. The word "supported" is the listing's own condition, so the reservation features should not be assumed for every restaurant that turns up in a search.

*Where does the booking happen?*
On Yelp. The listing's sentence reads: "For supported restaurants, you can check reservation availability and book a table on Yelp."

*How can someone see a menu or opening hours?*
The plugin lets a user open business pages on Yelp. Menus and hours are among the things offered there, together with reviews, photos and more detailed business information.

*Which tools does the plugin list?*
There is one entry under Tools in the marketplace listing, and its name is `yelp_search_local_businesses`.

*Does the reservation feature have a counterpart for businesses that are not restaurants?*
Service professionals have their own way of being contacted through the Yelp plugin. A user can request a quote from one by choosing a service and answering project questions.